**Question:** When should my Claude agent loop give up? Sometimes it gets cut off, sometimes it just chats instead of calling a tool.

**Answer:** The Claude Cookbook's baseline loop for the Claude API (Python) handles those as two cases. If `stop_reason` is `"max_tokens"` or `"refusal"`, the task ends and is counted as wrong. If the reply has no tool call, the loop sends one reminder message, and another reply without a tool call ends the task with nothing recorded.

```python
if m.stop_reason in ("max_tokens", "refusal"):  # counts as wrong
    break
recorder = next((b for b in uses if desk_agent.is_terminal(b.name)), None)
if recorder or (nudged and not uses):
    break
if not uses:
    nudged = True
    reminder = {"type": "text", "text": desk_agent.NUDGE_MESSAGE}
    history.append({"role": "user", "content": [reminder]})
    continue
```

`uses` holds the `tool_use` blocks, and `desk_agent` is the example's own module.